A freelance game programmer liked getting quicker answers from Claude Opus 4.8 while tweaking physics code, and he assumed that if the speedier option ever went away, his requests would simply run at the normal pace.

The option he relied on is fast mode, and his assumption was wrong for this model. The release notes for Claude Desktop v4.16336.0 (2026-11-03) deprecated fast mode for Claude Opus 4.8 as of October 30, 2026, and set its removal for November 30, 2026. After removal, a fast mode request on Opus 4.8 returns an error. It does not fall back to standard Opus 4.8.

To keep working with Claude Opus 4.8 past November 30, 2026, he has to stop requesting fast mode on that model himself, since no automatic switch to the standard version takes place.